`ZOOM_WEBHOOK_SECRET` / `WEBHOOK_SECRET_TOKEN` is a single row in the Zoom plugin's environment variables hub, the file in anthropics/knowledge-work-plugins that maps common `.env` keys across Zoom products. The hub lists these two names for webhooks and event validation. It says the value is found at Zoom Marketplace -> Event Subscriptions -> Secret Token.